**How to verify a Python upgrade from `anthropic` 0.x to 1.x**

Once the edits are made, three checks show whether the upgrade holds together. Here the scope, meaning the code being upgraded, is `src/`.

**1. Compile the scope.** This command must pass:

```bash
python -m compileall -q src/
```

**2. Run the type checker** if the project has one configured, such as `pyright` or `mypy`. It is an effective test because nearly every call site that was missed turns up as a type error against 1.x. Run the test suite too when it works without credentials.

**3. Confirm the install.** With 1.x present in the environment, run:

```bash
python -c "import anthropic, httpx2; print(anthropic.__version__)"
```

`httpx2` is the HTTP library that 1.x depends on, the maintained fork of `httpx`. The command shows that both packages import and prints the installed SDK version.

Two runtime failures deserve a separate manual look, because they depend on values and environment:

- **Header values.** Search custom headers for `bytes`. Version 1.x raises on them, and calling `.decode()` on the value fixes it.
- **Bedrock clients.** `AnthropicBedrock()` and `AsyncAnthropicBedrock()` raise `ValueError` when constructed with no AWS region available. The 0.x behaviour, a warning followed by use of `us-east-1`, is gone, so code that compiles cleanly can still fail on startup in an environment without a region.